An install count of 319,887 appeared on the Claude marketplace page for a browser automation and end-to-end testing MCP server made by Microsoft. The figure belonged to Playwright, the plugin that lets Claude work with a web page's accessibility tree, its structured accessibility data, to carry out browser tasks such as clicking elements and filling forms.